**Q: I'm writing a forecast script for Claude in Microsoft Foundry. At the moment it multiplies the $0.01 CCU price by our discount. Right approach?**

Move the discount one step earlier. The price of a Claude Consumption Unit (CCU) is fixed at $0.01 USD, and a discount reduces how many CCUs are metered. Anthropic's order, on both Claude in Microsoft Foundry and Claude Platform on AWS, is:

1. Rate token usage in USD at the standard per-model, per-feature rates.
2. Apply any negotiated discount.
3. Convert to CCUs at $0.01 USD each.

Take 10 million base input tokens and 2 million output tokens on Claude Sonnet 4.6, at $3 and $15 per million. That comes to $60, or 6,000 CCUs. With a hypothetical 15 percent discount it becomes $51, metered as 5,100 CCUs.